**A settings change that seems to erase everything else**

An administrator at a tutoring company keeps a local copy of each Claude Managed Agents (beta) session's configuration. After one setting is changed, her script overwrites the copy with the notification it receives, and most of the other settings turn up blank.

The notification is the session updated event, `BetaManagedAgentsSessionUpdatedEvent`, on `GET /v1/sessions/{session_id}/events/stream`. It is emitted when an UpdateSession request changed at least one field, and it carries only the fields that changed. A field that is absent was simply not part of the update, so her script should merge the event's changed fields into the saved copy instead of replacing it.

Timing matters as well: the new configuration applies from the next turn. If she updates a session in the middle of a turn, she should look for the effect on the turn that follows.